**Temporary settings without a second `AnthropicClient`**

*We share one client across our .NET app. One job needs different settings. I'd rather not build another client with its own connections, and I can't have the shared one changed. Options?*

Use `WithOptions`. In the Anthropic C# SDK you can call it on any client or service to work temporarily with a modified configuration. It reuses the same connection and thread pools, which answers your first concern.

Your second concern is covered too, because `WithOptions` leaves the original client or service unaffected. The job makes its Claude API call through the result of `WithOptions`, and the rest of the application continues with the shared `AnthropicClient` and the settings it already had.